A mobile lead at a fitness startup is planning live group classes. His company has a website, native iPhone and Android apps, and a newer cross-platform app written in Flutter. He wants to know where he can drop in ready-made Zoom video screens and where his team has to draw its own.

According to the Zoom plugin's reference in Anthropic's knowledge-work-plugins repository, the Zoom Video SDK UI Toolkit (Zoom's pre-built video chat interface) exists on three platforms:

- Web, as the package `@zoom/videosdk-zoom-ui-toolkit`
- iOS, in the repo zoom/videosdk-zoom-ui-toolkit-ios
- Android, in the repo zoom/videosdk-uitoolkit-android-sample

React Native and Flutter have no toolkit. On those two, developers use the SDK together with a custom UI. His website and native apps can therefore take the pre-built components, while the Flutter app needs its video screens built by his team.